**For organization webhooks on the Claude API, I assumed that with a customer-managed key every field of an endpoint is encrypted with it, the URL included. Is that right?**

Not quite. Organization webhook endpoints (beta, managed with the Admin API under `/v1/organizations/webhooks`) are the URLs where Anthropic sends events about your organization, and Anthropic keeps them in your organization's default workspace. When that workspace uses a customer-managed encryption key, three values per endpoint are encrypted with your key: `name`, `description`, and the signing secret that you use to verify deliveries. Other fields, `url` among them, are not encrypted with your key. Endpoints created before your key took effect are an exception: their values stay under Anthropic's key until a later request encrypts them.